A headline score from a Claude eval can be contaminated in either direction: a crashed grader that quietly yields a pass inflates it, and a timeout that quietly yields 0 deflates it. Other events can be mixed in with real answers the same way, namely rate-limit or API errors that outlast the retries, outputs that cannot be parsed, tools that throw, and responses clipped by `max_tokens`. An auditor should check how the runner treats each one. The property being verified is that infra failures are distinguished from model failures.